A data steward at a fitness-tracker company spends his days keeping event and property names tidy in Amplitude. He asks a colleague whether hooking Amplitude up to Claude offers anything named for managing or finding such items.

It does. The Amplitude connector for Claude, listed in the Claude marketplace, includes three tools that begin with `manage_`:

```
manage_amp_entities
manage_amp_events
manage_amp_properties
```

It also includes two tools that begin with `search_`:

```
search_amp_data_taxonomy
search_amp_entities
```

Events and properties, the two things he looks after, each appear in the name of a manage tool. Entities show up in both groups, as `manage_amp_entities` and `search_amp_entities`. Together these are five of the 24 tools the listing names, and he can add the connector with the listing's "Add to Claude" button.